**How to write shared tasks and CER frames for a differentiated science lesson**

These steps follow the science rules of `k12-lesson-differentiation`, a skill in Anthropic's anthropics/k12-teacher-skills repository that turns one lesson into versions for below, at and above proficiency tiers. The content goes into the skill's `differentiation.json` file. CER refers to a response organized as claim, evidence and reasoning.

1. Identify the investigation and CER tasks that every tier will do. Give each one its own key, starting at `shared.t1` and continuing through `tN`. Two tasks never share a key.

2. Split each task into its two facets. Write the `student` part as the task itself. Write the `teacher` part as a plain sentence that names the difficulty and says what to watch for.

3. Put the CER frames in `shared.sentence_frames`. They are plain text, their blanks are sized for handwriting, and they are placed with the writing space of the task. The skill's worksheet template shows this sentence support: "I claim ____. My evidence is ____. This supports my claim because ____."

4. Check the wording against any OpenSciEd (OSE) materials that the lesson draws on. For copyright reasons, the skill tells Claude not to reproduce OSE student-facing text verbatim. The rule applies to investigation instructions, phenomenon descriptions and CER prompts drawn from OSE materials, so a `student` facet based on an OSE investigation cannot copy its instructions word for word.

A worksheet then pulls each task by its key, so the task text is never retyped and stays identical on all three tiers:

```json
{"type": "from_shared", "key": "tN", "label": "N"}
```